**Why the order of steps in a file check matters**

File checks belong to Inference hooks and are in beta for Claude Enterprise organizations. They let an organization's own AI security server approve or refuse some files that members upload on claude.ai. Much of their behavior follows from the order in which Anthropic works. The sequence below applies when **Check files** and **Enforce verdicts** are on, shadow mode is not in effect, and the upload falls inside the rollout percentage.

1. **Attachment.** The check starts here. A file's details go to the server when the member attaches it, not when the message is sent, and members should be told so.
2. **Size.** The organization's size limit is tested before anything goes out. A file over the limit produces no request to the server, and Anthropic refuses it by default. Such a file isn't refused in shadow mode, outside the rollout percentage, or under **Allow with no check**.
3. **Labels.** Anthropic reads the sensitivity labels itself. A security team can therefore check Microsoft Purview sensitivity labels (MIP labels) without inspecting the full file.
4. **Request.** Anthropic sends a file frame, the request that describes the upload, and the upload waits. The labels are in it either way. The whole file is in it only if **Send file content** is on.
5. **Verdict.** The server answers within the organization's **File verdict timeout (ms)**.
6. **Outcome.** After `allow`, the file proceeds as usual. After `deny`, Anthropic doesn't store the file or pass that upload to Claude.

Steps 5 and 6 assume that an answer arrives. A silent server leaves the result to the **Failure handling** setting.